**Why copy-on-select stops working in fullscreen Claude Code**

You drag across text in Claude Code's fullscreen rendering (a research preview), but the terminal's usual copy-on-select never fires, and tools such as Kitty hints or tmux copy mode act as if nothing is selected. The highlighted range belongs to Claude Code and never enters the terminal's own selection buffer. People hit this most over SSH and within tmux. The reason is mouse capture: Claude Code is taking the mouse events that the terminal would otherwise handle.